**I was looking through the Music Generator plugin for Claude and noticed something called midi-arrangement-megascenes. Am I right that it's the part that kicks in when I hand over my own MIDI notes and want a finished instrumental back?**

Yes, that's its purpose. The midi-arrangement-megascenes component of the Music Generator plugin is meant for when a person wants an instrumental arrangement of MIDI notes that they supply. Its instructions tell Claude to do two things: create the finished file with MegaScenes, and then give the person the link to that file. The description in the Claude marketplace listing reads: "Use when the person wants an instrumental arrangement of supplied MIDI notes: create the finished file with MegaScenes and give them its file link."